**We build params objects separately and pass them to the Models methods later. Which of those types lost `betas`?**

In the Claude SDKs for API version `2026-10-21`, these non-beta Models parameter types no longer carry `betas`:

- Python: `anthropic.types.ModelListParams`
- TypeScript: `Anthropic.ModelRetrieveParams` and `Anthropic.ModelListParams`
- PHP: `Anthropic\Models\ModelRetrieveParams` and `Anthropic\Models\ModelListParams`
- Ruby: `Anthropic::ModelRetrieveParams` and `Anthropic::ModelListParams`

The removal follows the methods, since the non-beta list and retrieve calls stopped taking `betas`. Wherever your code sets that key, property or field on one of these types, remove it. If the request still needs a beta header, make it through `client.beta.models`, or through `$client->beta->models` in PHP.